**Prefix check: what makes it fail on Claude Fable 5.2**

A prefix check is a test, applied to every Claude Fable 5.2 request, that catches mid-conversation edits. It fails when two things happen together: `system`, `tools` or earlier messages change, and thinking blocks are then sent back. Thinking that already follows the change is invalid, so the request receives a 400 error. Applications that assemble the `messages` array in their own code are the ones exposed. Where Claude Code, claude.ai, Claude Managed Agents or the Claude Agent SDK manages the history, nothing changes.